Claude Opus 5.5, Claude Sonnet 5.6 and Claude Haiku 5.5 are among the models that Microsoft Foundry offers both hosted on Azure and hosted on Anthropic. The full set, with default deployment names:

- Claude Opus 5.5: `claude-opus-5-5`
- Claude Opus 5: `claude-opus-5`
- Claude Opus 4.8: `claude-opus-4-8`
- Claude Sonnet 5.6: `claude-sonnet-5-6`
- Claude Sonnet 5.5: `claude-sonnet-5-5`
- Claude Sonnet 5: `claude-sonnet-5`
- Claude Haiku 5.5: `claude-haiku-5-5`
- Claude Haiku 4.5: `claude-haiku-4-5`

The hosting option is chosen when you configure the deployment.